`"type": "anthropic"` marks an entry in the Claude Messages API `container` as one of Anthropic's pre-built Agent Skills, identified by a short `skill_id` such as `xlsx` for Excel. Its counterpart, `"type": "custom"`, marks a Skill you uploaded, identified by a `skill_01...` ID. One `skills` list can hold both kinds, and both need code execution. These Python values pair Excel with a custom DCF analysis Skill for a financial model:

```python
container = {
    "skills": [
        {"type": "anthropic", "skill_id": "xlsx", "version": "latest"},
        {"type": "custom", "skill_id": "skill_01AbCdEfGhIjKlMnOpQrStUv", "version": "latest"},
    ]
}
tools = [{"type": "code_execution_20250825", "name": "code_execution"}]
```